Identity and access management (IAM) is one example of the cloud account access controls that decide who can use Claude on a cloud platform. When a company uses Claude through such a platform, access is determined by those controls in its cloud account. An administrator asking why a given person can or cannot use Claude there should check the cloud account's access settings.